A student named Ji-woo is about to submit her first contribution to an open-source mapping library. She has a review command installed but does not know what kinds of check she can ask it for.

The command `/pr-review-toolkit:review-pr`, from the PR Review Toolkit plugin, accepts seven review aspects, which are keywords that name what to examine:

- `comments` analyzes comment accuracy and maintainability.
- `tests` reviews test coverage quality and completeness.
- `errors` checks error handling for silent failures.
- `types` analyzes type design and invariants, if new types were added.
- `code` is a general review against project guidelines.
- `simplify` simplifies code for clarity and maintainability.
- `all` runs all applicable reviews.

Ji-woo does not have to choose. With no argument, the command defaults to `all`:

```
/pr-review-toolkit:review-pr
```